A dental-practice software maker handles protected health information (PHI) and has signed a Business Associate Agreement (BAA) with Anthropic. Its developer wants zero retention on Claude's most capable models with safety records in the company's bucket. He figures that the BAA will unlock it, and that Amazon Bedrock or Google Cloud can serve as a fallback.

What he describes is Enterprise Frontier Safeguards (EFS), currently in beta, and both assumptions fail. On Claude Platform, accepting the EFS terms grants access only to organizations that don't process PHI. A BAA with Anthropic has no effect on that condition.

The cloud fallback is closed as well. For an organization with a BAA, EFS is not currently available on Claude Models on Google Cloud (Google managed) or on Amazon Bedrock. EFS is not HIPAA-eligible, and PHI must never be sent to a workspace that uses it.